**Getting the PowerShell tool in Claude Code outside Git Bash**

On Windows without Git Bash, Claude Code's PowerShell tool is enabled automatically, so nothing has to be configured. Linux, macOS, and WSL users who want the tool opt in. They need `pwsh` reachable on the `PATH`, and they turn the tool on by giving the environment variable `CLAUDE_CODE_USE_POWERSHELL_TOOL` the value `1`. An entry under `env` in a settings file keeps it on for every launch of `claude`:

```json
{
  "env": {
    "CLAUDE_CODE_USE_POWERSHELL_TOOL": "1"
  }
}
```